**Ember AI**

Ember AI is the chat interface in Campfire's accounting platform, and it is powered by Claude. It enables three kinds of work, as listed in Anthropic's case study on Campfire: natural language queries of financial data, audit support, and flux analyses with detailed commentary. Campfire is a modern accounting software provider for high-growth tech companies.